Morgan Stanley's break-investigation agent, developed with Anthropic using Claude Sonnet 4.6, processed 18,000 breaks in the first month it was used. Breaks are differences between financial records that don't match, and the agent worked through them across multiple systems to investigate them and identify their causes. Anthropic reported the figure in an article dated December 18, 2026.